A consultant is preparing a briefing on which kinds of organizations can try server-supplied skills in Claude during the test period. She needs to list who is left out, and to get the categories right.

Anthropic's November 24, 2026 changelog entry on Skills over MCP, the beta feature that lets an MCP server deliver skills alongside its tools, names two groups. During the beta, Skills over MCP isn't available to some organizations, including those with HIPAA, zero data retention, or FERPA. Separately, skills from connectors aren't available to some other organizations, including those with customer-managed keys. Both lists use the word "including", so her briefing should present the named cases as examples within each group and keep the two groups apart.